Readers of the release notes see nothing of a pull request except its title, so for a breaking change the title has to state what changes. Such pull requests are grouped apart from the others in the notes, and `(breaking changes)` appears in the release's title. What triggers this treatment is the `breaking-change` label, as described in CONTRIBUTING.md for Claude Code Action in the anthropics/claude-code-action GitHub repository.